**Worked example: one Claude Enterprise member, two custom roles**

Priya works at an organization on a Claude Enterprise plan. Her role is set to "Custom," and her groups assign her two custom roles, Support and Research.

**Connector tools.** Support sets one Jira tool to "Blocked," and Research sets it to "Always ask." Connector permissions are additive across roles, like capabilities, so the more permissive grant wins and Priya holds "Always ask." The organization-wide policy for the tool is "Always allow," so her effective ceiling is "Always ask." Her personal approval menu for that tool lists only "Needs approval" and "Blocked." Had her ceiling been "Always allow," the menu would also offer "Always allow," plus "Always ask" where that option is available. A ceiling of "Blocked" would gray the tool out.

**Models.** An administrator uses the Models tab of the role editor to choose which Claude models a role may use and the maximum effort level selectable on each, next to the role's default model and default effort level. Support grants Sonnet 5.5 with a lower effort cap. Research grants Sonnet 5.5 with a higher cap and also grants Opus 5.5. Model access adds up, so Priya gets both models, and her Sonnet 5.5 limit is the higher cap. Haiku models are available to her regardless, since they cannot be disabled.

**Two things that change the result.** If Opus 5.5 were disabled in the organization-level model setting, Research could not grant it, because that setting is the ceiling. If the organization turned on the model router (beta) and Priya had Auto, the router would override model access and effort limits for Haiku 5.5, Sonnet 5.5, and Opus 5.5 in the unified Claude experience.